Before assigning tickets, Hana, a product manager at a travel company, needs to know who does what when the chat assistant in their Android app hands a support conversation off. Does the web engineer raise the signal, or does the Android engineer?

The answer, for the observed Zoom Virtual Agent Android samples, is that both have a part, in a fixed direction. According to the Android reference map in the Zoom plugin's virtual-agent skill, a partner-built plugin in Anthropic's knowledge-work-plugins repository, `support_handoff` events are emitted from JavaScript and consumed in the native layer, meaning the app's own Android code. JavaScript sends the event and native code receives it. If Hana's team follows the samples, the ticket for handling `support_handoff` goes to the Android engineer, while the emitting end sits on the JavaScript side.